Context and model setting are separate for each investigator, while the container and the event stream are common to the team. An investigator here is a thread that the incident commander agent opens for a single on-call page, and its custom tool calls come through the very stream that carries the commander's. This arrangement on Claude Managed Agents is built in Part 2 of the Ship Your First Managed Agent workshop in Anthropic's anthropics/cwc-workshops repository.